A Code session that Claude Desktop on 3P (third-party) runs over SSH on a Linux or macOS host looks for its Vertex service-account JSON file under the user's home folder on the remote host, at the same place the file occupies under the home folder locally. This mapping depends on the local file being inside the home folder; for a file stored anywhere else on the local computer, a launcher is needed. The behavior applies whenever a path has been given in the managed-configuration key `inferenceVertexCredentialsFile`.